To teach an agent a task under the open standard that Anthropic donated to the Agentic AI Foundation, an author puts a `SKILL.md` file in a folder, together with whatever scripts or reference material the agent needs. That folder is called a skill. The standard itself, which exists to give agents specialized knowledge and workflows, is named Agent Skills.